TI-83 calculator programs that solved math homework and tests, and self-taught HTML that helped Pokémon cards sell better on eBay, were one secondary school student's first taste of the "magic" of coding. That student was Boris Cherny, who told the story as Head of Claude Code when he kicked off the keynote at Anthropic's Code w/ Claude London 2026.